**Q: Our LLM gateway exposes models under our own alias names. What context size does Claude Code think those have? I assumed it would pick something conservative.**

The default is large. Since v2.1.323, Claude Code assumes a 1M token context window for any model ID it doesn't recognize, and a gateway alias is a typical example. The assumption holds whichever way the developer connects: Amazon Bedrock or Google Cloud's Agent Platform format, Anthropic Messages format through `ANTHROPIC_BASE_URL`, or Claude apps gateway sign-in. If the model behind your alias has a different window, declare the real one. Claude Code has a client-side setting for correcting the window of a gateway or custom model ID, so the fix belongs in the client configuration.